**My manager sees renaming our Agent Skills to a common pattern as busywork. What do we actually gain?**

There are four practical gains from giving all your Agent Skills one naming pattern. Skills become easier to reference in documentation and in conversation. People can understand what a Skill does from its name alone. Organizing and searching through multiple Skills gets simpler. Finally, the skill library stays professional and cohesive. A set like `managing-databases`, `testing-code` and `writing-documentation` shows the effect, with every name in gerund form (verb + -ing), the style Anthropic suggests considering. Noun phrases such as `spreadsheet-analysis` and action-oriented names such as `process-pdfs` are acceptable too, so the team can standardize on either of those styles instead.